Halfway through a long sales forecast, a retail analytics app gets a response with no final answer. The developer sends the response back, and Claude can no longer find the cleaned dataset it wrote earlier.

The app uses the code execution tool on the Claude API, where Claude runs commands inside a sandboxed container. A response might carry the `pause_turn` stop reason, which means the API paused a long-running turn. Passing the response back as-is in a subsequent request lets Claude continue.

The missing dataset has a separate cause. The follow-up request also needs the container ID from the paused response, found in the top-level `container` object's `id` and sent in the top-level `container` request parameter. In the Python SDK that argument is `container=response.container.id`, where `response` is the paused response. Without the ID, the request runs in a new container, and files from earlier in the turn are lost.